**Reference: the 24 tools of the Egnyte MCP server, by purpose**

The Egnyte MCP server, listed in the Claude marketplace, offers 24 tools. An MCP (Model Context Protocol) server exposes tools, which are named operations that an AI agent can call. The marketplace page shows the Egnyte tools alphabetically, from `advanced_search` to `upload_file`. Sorted by purpose instead, they fall into four groups of six.

| Purpose | Tools |
|---|---|
| Search and retrieval | `search`, `advanced_search`, `fetch`, `get_file_content`, `list_filesystem_by_path`, `get_download_url` |
| Questions, summaries and agents | `ask_document`, `summarize_document`, `ask_ai_assistant`, `ask_agent`, `get_agent_ask_status`, `list_agents` |
| Uploading and organizing | `upload_file`, `get_upload_url`, `create_folder`, `set_file_metadata`, `list_metadata_namespaces`, `list_projects` |
| Links and comments | `create_link`, `get_link_details`, `list_links`, `create_comment`, `get_comment`, `list_comments` |

The names follow visible patterns. Three tools begin with `ask_`: `ask_agent`, `ask_ai_assistant` and `ask_document`. Three begin with `create_`: `create_comment`, `create_folder` and `create_link`. Two tools end in `_url`, with `get_download_url` in the retrieval group and `get_upload_url` in the upload group.

Links and comments mirror each other, since each has one tool to create, one to get and one to list. The get tools are named slightly differently: the one for links is `get_link_details`, while the one for comments is `get_comment`. Metadata has two tools, `set_file_metadata` and `list_metadata_namespaces`, both in the uploading and organizing group.